**cost-log.tsv in the Claude Code Migration Kit: what does the survey build step write there, and in what format?**

One timestamped line for the step. `prompts/05-survey-build.md` tells Claude to append it to `migration/cost-log.tsv`, creating the file with this header if it is absent:

```
step\ttimestamp\twall_clock_min\ttokens\tsubagents\tmodel
```

Rows are plain tab-separated values with no `key=` prefixes. Claude enters real values where they are available and `unknown` where they are not. The prompt's example of a valid row is:

```
3	2026-06-11T14:02Z	21	2035336	35	claude-sonnet-4-6
```

The step number and values vary from row to row, while the format stays the same.